**Decision guide: sites, content or diagrams in Cirra AI Salesforce Admin**

The Cirra AI Salesforce Admin plugin, listed in the Claude marketplace, divides Salesforce work among named skills. The questions below help choose between three of them, based on how the listing describes each.

**Is the request about a site?** Choose sf-experience-cloud, the Salesforce Experience Cloud site expert. Communities, portals and help centers all count as Experience Cloud sites, and this skill lists or inspects them. It is also the one to use for finding out which Experience Builder templates are available.

**Is the request about managed content?** That belongs to sf-cms, the Salesforce CMS content expert. Use it to create, update or clone CMS managed content, to publish or unpublish it, and to tag or search it. Managing CMS workspaces (spaces), folders or channels falls to the same skill.

**Does the request call for a visual explanation of architecture?** Pick sf-diagram. It creates Salesforce architecture diagrams in Mermaid, falling back to ASCII. Suitable subjects include role hierarchies, system landscapes, integration sequences, OAuth flows and data models (ERDs).

Some sample requests show how the choice works out. Inspecting a help center goes to sf-experience-cloud. Unpublishing a piece of CMS managed content or managing a CMS folder goes to sf-cms. Visualizing an OAuth flow or a role hierarchy goes to sf-diagram.